**Seven acknowledgments required to submit a connector**

Prompt injection, AI media generation, conversation data collection, financial transactions, first-party API usage, public documentation, and the directory guidelines are the policy areas an author acknowledges when submitting an MCP server to the Claude Connectors Directory. None of the seven is optional. The developer portal at claude.ai/directory/manage gathers them in a single step named Compliance.